# Design note: three cases where Claude Code doesn't pass input through literally

Claude Code sometimes adjusts or declines what you enter. Each case below has a specific trigger.

**A renderer switch in screen reader mode.** Ordinarily, `/tui fullscreen` switches to fullscreen rendering, saves the preference and relaunches the conversation intact. Future sessions then start in fullscreen unless a fullscreen start fails. Screen reader mode is different: output is always plain scrolling text, apart from attached background sessions. Outside those sessions, the command prints an explanation and leaves the renderer alone.

**Hidden characters in a paste.** If pasted text includes invisible Unicode characters, they are removed at the moment you press Enter.

**A placeholder with nothing behind it.** Large pastes appear in the prompt as `[Pasted text #N]` placeholders backed by cache files, and old cache files are eventually deleted. A prompt recalled from command history may therefore refer to a paste that is gone. Claude Code doesn't send the placeholder string as literal text, and it shows a notification naming the missing paste. What follows depends on the prompt:

- A plain prompt with other text in it is sent without the placeholder.
- A shell mode command or a `/` command is cancelled, because removing the placeholder would change what runs.
- A prompt that removal would leave empty is cancelled as well.

After a cancellation, the original text stays in the input with its placeholder. Delete the placeholder or edit the command, then submit again.